A wrapper script that Amara wrote for her mobile app repository stops at a numbered choice that nobody is around to make. She wants the script to run unattended, without someone typing 1 or 2.

The choice is the spawn mode question of `claude remote-control`, the command that starts Claude Code's Remote Control server. When it goes unanswered, Claude Code prints a message that begins:

```text
Remote Control did not start: "Choose [1/2] (default: 1):" got no answer.
```

Amara has two ways forward. She can run `claude remote-control` again and choose a spawn mode by hand, or she can name the mode with a flag so that the question is skipped. For a script, the flag fits, and its two forms are `--spawn=same-dir` and `--spawn=worktree`:

```text
claude remote-control --spawn=worktree
```